**Proxy rules for split Tenant Restrictions headers**

Tenant Restrictions for Claude (Enterprise plans and Console organizations) place two demands on a proxy that splits the organization allowlist across headers. First, it must send every slot declared by the `;n=K` suffix, where K is the total number of header lines. With `;n=3`, the request must carry `anthropic-allowed-org-ids`, `anthropic-allowed-org-ids1` and `anthropic-allowed-org-ids2`. Second, the proxy should overwrite these headers on every request instead of adding them only if they are absent.